Not every change to a user's personal settings reaches Anthropic's Compliance API activity feed at `GET /v1/compliance/activities`. The recorded ones are `web_search_enabled`, `artifacts_enabled`, `analysis_tool_enabled`, `mcp_tools_enabled`, `google_calendar_integration_enabled`, `conversation_preferences`, `cowork_global_instructions`, `cli_op_permissions_enabled`, `account_advisor_memory_enabled`, `claude_code_workflows_enabled`, `claude_code_pr_steward_enabled` and `claude_code_pr_steward_instructions`. Two more count when saved for one organization: `past_chat_search_enabled` and `enabled_saffron`, the memory setting. Settings outside these fourteen may still appear in older events. The activity type that carries these changes is `claude_user_settings_updated`.